A security-training platform answers learners in real time through `/v1/messages` on the Claude API. To keep the live code simple, its developer drops every unfinished or refused request into one queue, and the queue is later submitted in bulk.

One kind of item doesn't belong there. When a request enables Resumable Messages (beta, header `resumption-2026-10-08`), a refusal on `/v1/messages` can return an `available_on_other_model` token, which is meant for a retry on another model. A Message Batch doesn't accept that token. It has to be sent to `/v1/messages`.

The queue therefore needs a check before submission that routes `available_on_other_model` tokens back to the live endpoint. The reverse case doesn't come up, since a refusal inside a batch returns no resumption token. For ordinary pauses, the related rule is to resume a turn on the endpoint where it paused.